Enterprise plans for Claude.ai and Claude Cowork include four identity and access controls, as listed in Anthropic's Claude for legal adoption roadmap. The first is SSO (single sign-on) via SAML. The second is SCIM for user provisioning. Role-based access controls are the third, and admin-managed plugin marketplaces are the fourth. The controls are available for both surfaces.